A genealogy website opens a chat panel whenever someone views an ancestor's record, and most visitors never type anything. The Python developer delays all conversation setup until the first question, worried that each opened panel would call Claude.

That delay is unnecessary with the message thread helper in the Anthropic Python SDK (`anthropic` 2.2.0 or later). A message thread, a beta feature of the Messages API, is a short-lived server-side copy of a conversation. Calling `client.beta.messages.thread(...)` only builds the helper object and sends nothing to the API. The first `thread.send(...)` creates the thread on the server, and each later one is a continue request carrying only new messages.

```python
import anthropic

client = anthropic.Anthropic()
thread = client.beta.messages.thread(model="claude-opus-5-6", max_tokens=16000)  # no request
thread.send({"role": "user", "content": "What does 'yeoman' mean in this census?"})  # create
thread.send({"role": "user", "content": "Was it common in Devon?"})  # continue
```